**I'm new to maintaining this repo and an outside contributor sent a PR from their fork. How do I let Claude Approvals run its classifiers on it?**

You vouch for the commit. This works outside observe mode, and you need write access to the repository.

1. Read the change first.
2. Post a new comment on the pull request containing `@claude approvals rerun` followed by the full SHA of the latest commit:

```
@claude approvals rerun <full SHA of the latest commit>
```

That line must be the comment's only text, so put any note to the contributor in a separate comment. Classifiers, such as Code Review, can then run for that commit, and the runs are billed. A 😕 reaction on your comment means Claude Approvals didn't carry out the command in full.